`/ship` in Claude Code can push your branch for you, but one setup needs a manual step first. When your clone is of a GitLab, Bitbucket, or Azure DevOps repository and has more than one remote, push a new branch yourself before you run `/ship` to open the pull request.